# Worked Example: A Returns Help Box from Search to Link

A kitchen appliance store places a help box on its returns page, powered by Claude through the Claude API. All its questions concern returns, so the app searches first: it runs one search, then makes a single request to Claude, and the customer gets a quick answer. The known limit is that one search can miss articles when a question needs several, such as one that covers both returns and the warranty.

**The search.** For "How do I return an order?", the app finds "How to return an item" at help.example.com/returns and "When you get your refund" at help.example.com/refunds.

**The request.** One user message holds the question plus two `search_result` blocks, one per article. Each block gives the article's address as `source`, its `title`, its text, and `"citations": {"enabled": True}` (Python).

**The response.** Claude writes "You can start a return from the Orders page," and that text block comes with this citation:

```python
{
    "type": "search_result_location",
    "source": "help.example.com/returns",
    "title": "How to return an item",
    "cited_text": "Start a return from the Orders page. Returns are free.",
    # ...plus a few fields that locate the quote in your search results
}
```

The `cited_text` field quotes the article, and the omitted fields say where that quote sits in the search results the app sent.

**The link.** The `source` and `title` match what the app put in the block. The app uses the first as the link's target and the second as its label, so the customer sees "How to return an item" linking to help.example.com/returns. Because the answer identifies every article Claude used by title and source, the customer can open each one to read more or to double-check what Claude said.